The Claude Code engine in a Claude Desktop SSH remote session runs on the host and keeps going when Claude Desktop disconnects. It finishes the current turn, meaning Claude's work until it finishes responding, or it stops at a permission prompt. After that it idles. An idle engine can still start a turn by itself, for example when a `/loop` task comes due or a background command ends.